**Keep-tail versus the standard loop**

Compared with a standard on-demand compaction loop on the Claude API (beta header `compact-2026-09-04`), keep-tail compaction, which preserves recent turns verbatim, changes two steps.

| Step | Standard loop | Keep-tail |
| --- | --- | --- |
| Sent for compaction | Whole history | Older messages only |
| New history after the swap | Returned message alone | Returned message, then kept turns |

The `stop_reason` check stays as it is. So do all requests after the swap and the rules for continuing from the summary.